**Q: I took `readMcpResource()` in the TypeScript Agent SDK to be a general reader for any MCP resource, but it keeps rejecting my calls. What does it actually accept?**

It's narrower than that. You give it two things: the server's name exactly as `mcpServerStatus()` reports it, and a `ui://` URI. A typical URI is the `ui.resourceUri` that a tool declares in its `_meta`.

The call rejects in three situations:

- the URI uses any scheme other than `ui://`
- the server is an SDK MCP server, meaning one your own application hosts
- the server isn't connected

Also confirm that you're on TypeScript Agent SDK v0.3.280 or later and that the init message's `capabilities` contain `mcp_read_resource_v1`. What comes back is untrusted third-party HTML, which you should render in a sandbox.